**Claude Cowork: Questions and Answers**

These answers follow Anthropic's Claude Cowork product guide.

*What kind of output does Claude Cowork produce?*
It produces what the guide calls real deliverables. Examples are Excel files whose formulas work, PowerPoint decks and formatted documents, all of which can be handed off without reformatting.

*Can a spreadsheet or a deck be improved afterward?*
Yes. Spreadsheets and slides can be opened and refined further in Claude for Excel and Claude for PowerPoint.

*Does an analysis need one session and its presentation another?*
No. The guide says Claude can work across Excel, PowerPoint and Word while carrying context from one application to the next, so the analysis and the deck presenting it happen in a single session.

*How does Cowork approach a large task?*
It uses sub-agents, which split a large task into pieces and run the pieces in parallel. The purpose is to streamline the work.

*Can the same task be run more than once?*
Scheduled tasks cover this. A user saves a task once and then either runs it on demand or sets a cadence for it. Every Monday morning, every quarter close and every Friday at five are the cadences that the guide gives as examples.

*What carries over from one session to the next?*
In a Project, which gathers related tasks into their own workspace, four things persist across sessions: files, context, instructions and memory.